The paging loop in a public library system's Claude usage importer moves its bookmark forward on every pass, whether or not the call worked, and it crashes when a throttled reply arrives with no wait time.

A rate-limit 429 from the Claude Compliance API returns no data, so the pagination cursor (the bookmark) from the last successful page is still the right one. Keep it, wait, and resend. The wait is the number of seconds in the `retry-after` header. That header can be missing, for example when an intermediary strips it; the fallback is exponential backoff that begins at 1 second and doubles up to 60 seconds. In Python:

```python
def wait_seconds(headers, attempt):  # attempt starts at 0
    value = headers.get("retry-after")
    if value is not None:
        return int(value)
    return min(2 ** attempt, 60)
```

The importer should update its stored cursor only after a page succeeds.